**Our team runs Claude through a cloud provider rather than calling Anthropic directly. Can we still control which tool calls a managed agent is allowed to make?**

Yes, on the platforms that support the feature. It is called permission policies, part of Claude Managed Agents, and it is offered on four platforms: the Claude API, Claude Platform on AWS, Claude Models on Google Cloud (Anthropic managed), and Amazon Bedrock. On each one the status is beta and all models are covered. Amazon Bedrock has a difference to plan for: an agent toolset or MCP toolset sent without any policy gets `auto` there, or `always_ask` where `auto` isn't available.